**Assembling an Anthropic address for a Google Cloud allow list**

To let the setup file for customer-owned storage (part of Enterprise Frontier Safeguards, or EFS, in beta) grant Anthropic access while domain-restricted sharing is on, build each policy entry from three parts. Begin with `serviceAccount:`, finish with `@anthropic-storage-us.iam.gserviceaccount.com`, and put the account name in between, for example:

```
serviceAccount:anthropic-efs-review@anthropic-storage-us.iam.gserviceaccount.com
```

Seven Anthropic names fill the middle: `anthropic-efs-review`, `anthropic-efs-media-erasure`, `anthropic-efs-read`, `anthropic-efs-transcripts`, `anthropic-efs-ingest`, `anthropic-efs-verify` and `anthropic-efs-maintenance`.